A style checker for a regional newspaper passes its house style book to Claude as one Python string. The developer now wants to attach a reuse setting to that text alone, but a bare string has nowhere to hold an extra key.

The `system` parameter of the Claude API takes either a plain string or a list of text blocks. The string form pairs with automatic prompt caching, where `cache_control={"type": "ephemeral"}` sits at the top level of `client.messages.create` and the last cacheable block is cached. For manual caching, `system` becomes a list, because a text block is a dictionary that can carry its own `cache_control`:

```python
response = client.messages.create(
    model="claude-opus-5-6",
    max_tokens=16000,
    system=[{
        "type": "text",
        "text": style_book,
        "cache_control": {"type": "ephemeral"},  # default TTL is 5 minutes
    }],
    messages=[{"role": "user", "content": "Check this headline: Mayor Opens 3rd Bridge"}],
)
```